**Q: I hid deleted users from my per-person cost report, and now some pages come back short. Does a short page mean I've hit the end?**

No. On the Claude API's beta endpoint `GET /v1/organizations/analytics/cost`, a page may contain fewer than `limit` rows when `exclude_deleted_users` is true. Use `has_more` and `next_page` to paginate rather than counting rows.

The option defaults to false and requires `group_by[]=actor`. When true, it omits rows whose `actor` is a `user_actor` with `deleted: true`. Rows for other actor types, and rows whose `actor` is null, are always kept.

```
GET /v1/organizations/analytics/cost?starting_at=2026-03-01T00:00:00Z&group_by[]=actor&exclude_deleted_users=true
```